A graduate student studying long-running coding agents opens a demo project and has to decide which of two Python scripts to read to understand how the conversation with the model is managed. In riv2025-long-horizon-coding-agent-demo, an archived agent that builds full-stack apps from GitHub issues, the two scripts divide the work.

`bedrock_entrypoint.py` is the main orchestrator. It clones the repository, reads the `PROJECT_NAME` environment variable, resolves the path to the build plan, sets up the environment and spawns `claude_code.py` as a subprocess. It handles both GitHub mode, where work comes from issues, and legacy mode.

The student's answer lies in `claude_code.py`, the agent session manager. That file wraps the Claude Agent SDK and loads `BUILD_PLAN.md` (the project specification), the system prompts and the example tests. It also manages the conversation loop, screenshots and git operations.